**I got `off reason=rules_too_large` from the auto mode check. And what if I hit a reason I've never seen?**

Both get the same handling. In a Claude Code self-hosted runner's log, only `network_or_provider`, `variable_off` and `betas_off` have their own fixes on the `auto mode server check` line, which reports whether server-side classifier review reached the session. For `rules_too_large`, `anthropic`, `set_by_server`, or any other reason, run the test again later. Should the reason come back, report an issue and include the session's ID.

One case needs no action: a Claude Tag session showing `anthropic` or `set_by_server` when Anthropic hasn't turned the review on for your Claude Tag sessions. Leave that setup unchanged. The check requires Claude Code v2.1.341 or later on runner and session, and self-hosted environments are in public beta on Team and Enterprise plans.